**Q: Where does a system prompt go when I use Claude's Message Batches API? I was going to put one next to the `requests` array so it covers the whole batch.**

Place it inside each request instead. On the beta `POST /v1/messages/batches` endpoint, every item in `requests` has a `params` object that holds the Messages API creation parameters for that individual request. A system prompt can be included with the top-level `system` parameter of those parameters. "Top-level" here means the top level of `params`, alongside `model`, `max_tokens` and `messages`. Because `params` belongs to one request, add `system` to each request that needs a system prompt, and vary it from request to request if the tasks differ.